**Any value does not mean every value**

**Any value**, a setting that an organization owner can choose for a Claude project tag key, doesn't erase the key's earlier list. The key keeps it, and any values archived on that list continue to be refused. Code using the beta project tag endpoints of the Claude Admin API won't see the list for such a key, because the API doesn't return it.